`MeetingShareCtrlEventListener` is the share event listener class in the Windows Meeting SDK example of the partner-built Zoom plugin, kept in Anthropic's knowledge-work-plugins repository. It derives from the SDK interface `IMeetingShareCtrlEvent` and overrides six of its callbacks, all of which return `void`. Their declarations are as follows.

```cpp
virtual void onSharingStatus(
    ZOOMSDK::SharingStatus status,
    unsigned int userId
) override;
virtual void onLockShareStatus(bool bLocked) override;
virtual void onShareContentNotification(
    ZOOMSDK::ShareInfo* shareInfo
) override;
virtual void onMultiShareSwitchToSingleShareNeedConfirm(
    ZOOMSDK::IShareSwitchMultiToSingleConfirmHandler* handler
) override;
virtual void onShareSettingTypeChangedNotification(
    ZOOMSDK::ShareSettingType type
) override;
virtual void onSharedVideoEnded() override;
```